**Q: A colleague told me the Claude you DM in Slack is a different one from the Claude in our channels. Is one of them better?**

Your colleague is mistaken. With Claude Tag, which adds Claude to a team's Slack workspace as a member, Claude itself is the same in a DM, a public channel and a private channel. Three things around it change: who can join the work, what Claude can reach, and where Claude keeps what it learns. On the first point, a DM is between you and Claude, a public channel is open to anyone on the team, and a private channel is for a specific group. Pick the place by those differences.